A student in an immigration clinic receives a drafted "we're waiting" note and sees a bracketed line sitting above the greeting. She isn't sure whether it should stay in the copy her client reads.

It should not. The client-letter skill in the legal-clinic plugin of Anthropic's claude-for-legal repository places this review label above the brief status update template:

`[AI-ASSISTED DRAFT — requires review per plugin config supervision step]`

The label is a note for the student, telling her the draft still needs review under the clinic's supervision step. It isn't addressed to the client, and it must be stripped before sending. The skill keeps it outside the letter body, either above the rendered template or in a header the student deletes, and says that if the tag ends up in the client-facing copy, the skill has failed.